**Download in, sync back: memory for agents on self-hosted sandboxes**

Data moved in two directions when a Claude Managed Agents session in a self-hosted sandbox used stored memory. A copy came into the sandbox at `mount_path`, and the agent's edits went back out to the origin. The resources involved were memory stores, which such sessions could attach starting August 19, 2026. The transfers were done by the SDK workers in three languages: Go, TypeScript, and Python.